`examples/`, in an Anthropic SDK repository on GitHub, is where the runnable programs for that SDK are kept. All eight repositories have one: Python, TypeScript, Java, Go, Ruby, C#, PHP and Rust. The programs act as the reference for exact per-language syntax, so a C# developer reads those in `anthropic-sdk-csharp` and a Go developer reads those in `anthropic-sdk-go`. Contents differ in one known way, as Rust's directory lacks the refusal-fallback examples.